If a workspace on Claude Platform on AWS must never hold files or batches, denying creation alone is a partial lockdown, and the remaining file and batch operations need denying as well. For files, the IAM Deny statement should name `aws-external-anthropic:CreateFile`, `aws-external-anthropic:GetFile`, `aws-external-anthropic:ListFiles` and `aws-external-anthropic:DeleteFile`. For batches, it should name `aws-external-anthropic:CreateBatchInference`, `aws-external-anthropic:GetBatchInference`, `aws-external-anthropic:ListBatchInferences`, `aws-external-anthropic:CancelBatchInference` and `aws-external-anthropic:DeleteBatchInference`. Scoped to the workspace ARN, these four file actions and five batch actions make up the complete lockdown.